**`stop_details.recommended_model` and the limits of what it covers**

`stop_details.recommended_model` names a model on a Claude API refusal when the fallback model, the one meant to take over the refused request, was rate limited or overloaded. It points to one cause of a refusal surviving fallback: the fallback model couldn't run. Those two capacity conditions don't exhaust the possibilities, since there are other cases in which no fallback runs. In Python, the field can be read like this:

```python
if response.stop_reason == "refusal":
    print(response.stop_details.recommended_model)
```